**We recorded that a batch of test sessions last month used version 5 of our agent in Claude Managed Agents. Could someone have modified version 5 since then?**

No. An agent's version history in Claude Managed Agents is append-only, so a past version cannot be edited by you or by a teammate. Version 5 holds the same configuration today that it held when it was created.

Any change made since then went through `POST /v1/agents/{id}`, and each update that changed the agent added a new version with the next number. To repeat your tests on the original configuration, create sessions that reference it explicitly with `{type: "agent", id, version: 5}`.